**Decision guide: does a request fit Codetenet's software-engineering skill?**

The Codetenet plugin for Claude contains exactly one component, a skill named `software-engineering`. Its stated job is to "review or improve software engineering decisions and code quality using established principles and laws." The questions below help match a request to that job.

**Is the request one that the skill names?** The skill's description says to use it when a user asks for work such as the following:

- *Architecture evaluation*, for example asking whether a proposed system design is sound.
- *Implementation planning*, for example asking how to approach building a feature.
- *Code review*, for example asking for an assessment of a change.
- *Debugging*, for example asking for help in tracking down a fault.

**Does the request fall in the plugin's wider scope?** Codetenet's marketplace listing says that it guides AI coding agents through architecture, implementation, debugging, refactoring, security, performance, testing and code reviews. A request about refactoring, security, performance or testing is thus within the scope that the listing claims for the plugin.

**Does the programming language matter?** The listing calls Codetenet language-agnostic, meaning that it is not built around any single language, and also describes it as comprehensive.

**Is the aim to assess or to change?** Either fits. The skill is described as both reviewing and improving, and it applies to engineering decisions as well as to code quality.